An office manager at a small architecture firm runs several Jotform forms and wants to know which jobs a Claude plugin can take on before he adds it. He looks up Form Creator in the Claude marketplace.

Under "What's included," the Form Creator listing shows six skills, each covering one kind of request:

- `analyze-submissions` answers questions about what people answered on a form.
- `create-form` creates a new form or quiz, or copies or imports an existing form.
- `display-form` shows an existing form so the user can see or try it.
- `edit-form` changes an existing form.
- `list-forms` finds or lists the user's forms by name, topic or date.
- `list-submissions` shows the responses that a form received.

Four of the six deal with the forms themselves, and two deal with their responses.